**Is keeping the last few turns verbatim after a compaction summary generally available now? I'd like to drop the beta flag from our client.**

Leave the flag in. Keep-tail compaction, where older turns become a summary and recent turns follow it word for word, is still a beta feature of the Claude Messages API, and only select models support it. The required beta header is `compact-2026-09-04`. Both requests carry it: the one that asks for the summary and the one that continues from it. In the Python SDK, pass it through `betas`:

```python
summary = client.beta.messages.create(
    model="claude-opus-5-6",
    max_tokens=16000,
    betas=["compact-2026-09-04"],
    messages=older,
    compaction={"type": "summarize"},
)
```

Here `older` holds the messages before your cut point. Check your model against your platform's list as well, because support differs between platforms.